The AI Governance Legal plugin in the Claude marketplace includes six skills: ai-inventory, aia-generation, cold-start-interview, customize, matter-workspace and policy-monitor. In that order, they track AI systems under the EU AI Act, run AI impact assessments, learn the user's governance practice, adjust the practice profile, manage separate workspaces for matters, and keep the AI policy current with practice.